# Code review: a `worktree` block in a project's Claude Code settings

A pull request adds this to the shared project file `.claude/settings.json`, to configure the git worktrees that Claude Code creates:

```json
{
  "worktree": {
    "sparsePaths": ["packages/my-app", "shared/utils"],
    "symlinkDirectories": ["node_modules", ".cache"],
    "location": "~/worktrees"
  }
}
```

**`location`: remove it from this file.** The `worktree` object is valid in user, project, local, or managed settings, but `location` is the one sub-key limited to user scope. It belongs in `~/.claude/settings.json` on the remote machine. It also has a narrow purpose: it chooses the folder where Claude Desktop SSH sessions create worktrees on that machine, replacing the default `<project-root>/.claude/worktrees/`. It needs Claude Desktop v1.44121.0 or later, and no reader other than the desktop app uses it. The `--worktree` flag, the `EnterWorktree` tool, isolated subagents, and background sessions ignore it. The value has a valid form, since an absolute path or a path starting with `~/` is accepted. After the move, a **Worktree folder** set on the SSH connection in Desktop still wins over the key, and Desktop keeps worktrees inside the project if the organization restricts which folders sessions may use.

**`sparsePaths`: add `.claude`.** This key limits the checkout to the listed directories plus root-level files. Listing `.claude` gives every worktree the repository's `.claude/settings.json` and `.claude/rules/`.

**`symlinkDirectories`: approved.** Both entries are relative to the repository root, as required. By default nothing is symlinked. With this list, worktrees from `--worktree`, `EnterWorktree`, isolated subagents, and background sessions link to the main repository's directories, avoiding duplicates on disk.

Suggested version:

```json
{
  "worktree": {
    "sparsePaths": [".claude", "packages/my-app", "shared/utils"],
    "symlinkDirectories": ["node_modules", ".cache"]
  }
}
```